**Tracing `admin-key:<id>` entries and replacing a gateway admin key**

An audit log entry from a Claude apps gateway that reads `admin-key:terraform` points to the static admin key whose `id` is `terraform`, which is how each action is tied to a particular key. Replacing a key takes three steps in order. List the new key alongside the existing one, move the clients to it, and delete the old entry last. Old and new can coexist because `admin.write_keys` and `admin.read_keys` in `gateway.yaml` are arrays.

```yaml
admin:
  write_keys:
    - { id: terraform, key: "${GATEWAY_ADMIN_WRITE_KEY_TF}" }
    - { id: ci,        key: "${GATEWAY_ADMIN_WRITE_KEY_CI}" }
```